`asyncio.gather(*inflight, return_exceptions=True)` is the waiting half of a graceful exit for a Python webhook-triggered Claude Managed Agents worker (beta). `inflight` is the set of tasks still running work items, and each one is canceled first:

```python
async def shutdown() -> None:
    for task in inflight:
        task.cancel()
    await asyncio.gather(*inflight, return_exceptions=True)
```

During that wait, a running work item can upload its changed memory files and remove its store directories before the process exits.